`BetaSomeTool` is a placeholder, not a class to use literally. In the Anthropic C# SDK's beta request pattern for the Claude API, it marks the spot where a feature's actual beta tool class goes. The tool is an element of a `BetaToolUnion[]` assigned to `Tools` on the `MessageCreateParams` from `Anthropic.Models.Beta.Messages`, next to `Model`, `MaxTokens`, `Betas` and `Messages`.

```csharp
var response = await client.Beta.Messages.Create(new MessageCreateParams
{
    Model = "claude-opus-5-6",
    MaxTokens = 4096,
    Betas = ["<beta-flag>"],
    Messages = [ new BetaUserMessageParam { Content = "..." } ],
    Tools = new BetaToolUnion[] { new BetaSomeTool { ... } },
});
```